SpotDraft's plugin for Claude, which links Claude to a SpotDraft contract workspace, has four legal intake tools among the 24 it lists. They are `create_legal_intake`, `delete_legal_intake`, `get_legal_intakes` and `get_legal_intake_by_id`. Two of these names begin with `get_`, one begins with `create_` and one begins with `delete_`.